CodeRabbit, a code review platform that uses Claude, addresses problems that Anthropic's case study of the company lays out in two parts. One is fragmented quality assurance: development teams need multiple specialized tools to cover different languages and frameworks. The other is the weakness of security scanning tools, which overwhelm teams with false positives, meaning alerts about problems that are not real, while missing vulnerabilities that depend on context.